**Letting the client's model use tools on an MCP server's behalf**

An MCP (Model Context Protocol) server that wants a generation from the client's language model, with tool use allowed, asks for it through sampling. It adds a list of tool definitions called `tools` to the params of `sampling/createMessage`, and it may add `toolChoice` as well. Client support comes first: sending a tool-enabled request to a client that never declared `sampling.tools` is forbidden (MUST NOT).

```json
"tools": [{ "name": "get_weather", "description": "Get current weather for a city", "inputSchema": { "type": "object", "properties": { "city": { "type": "string" } }, "required": ["city"] } }],
"toolChoice": { "mode": "auto" }
```

Protocol version `2026-07-28` deprecated sampling, so new implementations SHOULD NOT build on it.